**Q: I denied a skill with a `Skill(anthropic-skills:<name>)` rule. Does that still hold when Claude Desktop hands the same skill to Claude Code as a plugin?**

It does as of Claude Code 2.1.283 (September 25, 2026). That release changed `Skill(anthropic-skills:<name>)` deny rules to also block the named skill when Claude Desktop delivers it as a plugin.

The release changed a second form of deny rule as well: `Skill(skill:<name>)` denies now match the skill's alias and its display name. The two rule patterns, where `<name>` stands for the skill's name, are:

```
Skill(anthropic-skills:<name>)
Skill(skill:<name>)
```

Both changes were described for deny rules, the permission rules that block a skill.